The `tool_result` blocks returned for a partly failed batch action (several computer use calls in one response) tell Claude what state the sequence reached. With `computer_toolset_20260801`, a model such as `claude-opus-5-6` reads three things from them: the actions that succeeded, the one that failed, and those that were skipped. Failed and skipped actions both carry `is_error: true`, with different text. The model uses this information to replan on its next turn.